A rough spreadsheet of subsidiaries is enough for Anthropic's corporate-legal plugin to capture a company's entity structure, and the plugin prefers such an upload because it is quicker and more accurate than recall. From an org chart or entity list, Claude pulls names, entity types such as Corp, LLC, Ltd or branch, jurisdictions of formation, ownership chains with percentages, and dormant or inactive flags, then writes them under `## Entity Management` in the plugin config. This 2–3 minute step, run only if active, is the Entity Management module (Part 2E) of the cold-start-interview skill.